**Rollout dates for `browser_toolset_20260801` and `computer_toolset_20260801`**

`browser_toolset_20260801` (browser use) and `computer_toolset_20260801` (computer use) rolled out on consecutive days:

| Date | Platform |
|---|---|
| August 19, 2026 | Claude API |
| August 20, 2026 | Google Cloud |

The model list matched on both platforms: Claude Fable 5, Claude Mythos 5, Claude Opus 5, Claude Sonnet 5, and Claude Opus 4.8. Google Cloud requests took `tools` entries identical to those sent on the Claude API.